The settings screen of a restaurant-inventory product flips to "Connected" whenever a restaurant group's browser comes back from approving Claude charges. One group sees "Connected" although nothing was ever linked, because the handler treats every return visit as a success.

In Linked billing (Claude Platform OAuth, beta), where a customer approves your app so that their Claude organization pays for requests, the callback from `auth.claude.com` can carry an `error` parameter in place of an authorization code. In that case no connection exists, and there is no code to exchange. The back end should look for `error` after validating `state` and `iss` and before attempting the exchange. In Python, with the callback's query in `params`:

```python
if "error" in params:
    raise PermissionError(params["error"])
```

The screen should show "Connected" only after the code exchange returns a `connection_id`.